Live progress during a Claude API turn that calls tools has two parts, the words of the reply and the JSON arguments being built. In Python, one `for event in stream` loop inside `client.messages.stream(...)` covers both, using `end=""` to avoid line breaks and `flush=True` to show output at once. Argument fragments come without delay when eager input streaming is enabled on the tool. Words arrive as `"text"` events, and argument fragments arrive as `"input_json"` events.

```python
with client.messages.stream(model="claude-opus-5-6", max_tokens=64000,
                            tools=tools, messages=messages) as stream:
    for event in stream:
        if event.type == "input_json":
            print(event.partial_json, end="", flush=True)
        elif event.type == "text":
            print(event.text, end="", flush=True)
```